So that a repeated request gets a documented, consistent answer, a newly decided AI use case should be written into the company's use case registry. Claude is told to suggest this whenever a triage ends in a classification that is missing from the registry, whether because nothing matched or because a near-match exposed a gap. The suggestion opens with "I'd suggest adding this to your use case registry." It is Step 6 of use-case-triage, a skill of the ai-governance-legal plugin in Anthropic's claude-for-legal repository.